Claude project tags (beta, Enterprise plans) report spend by project for chat in a project and for the unified chat and Cowork experience in a project. The new version of projects (beta) is covered with limits. A Cowork task on the user's computer counts after updating to Claude Desktop 3.6556.1 or later and picking one project for the task. Claude Code in the terminal or on desktop counts once its project is set, which requires Claude Code 2.1.305 or later, or Claude Desktop 3.6556.1 or later.